**Q: When Anthropic's protocol-writing skill describes existing treatments, what does it have to say about them?**

It has to say what they are, how well they work and where they fall short. The clinical-trial-protocol skill in Anthropic's healthcare plugin handles this in Current Standard of Care, subsection B of the protocol Background.

Claude is told to describe first-line treatments, meaning the drugs, devices and procedures currently used. Outcomes from pivotal trials are cited by NCT number, the ClinicalTrials.gov trial identifier, taken from the skill's Step 1 research. The subsection also reports response rates, survival data and symptom-improvement statistics.

The limitations come in four kinds: the percentage of responders, safety and tolerability issues, practical barriers such as cost and access, and unmet needs in subgroups.